# Look-alike concepts in the `shopping_agent` package, compared

The `shopping_agent` package is the core of the shopping agent in Anthropic's anthropics/commerce-agents repository. Several of its parts come in pairs or small groups that sound similar and do different jobs.

## Two ways an item can be missing

Both names are in `backend.py`.

| Name | Meaning |
|---|---|
| `NotOffered` | One item or seller is not served. |
| `Unavailable` | The item is in the catalog but is out of stock. |

## Two halves of the prompt

Both builders are in `prompt.py`.

| Builder | Treatment |
|---|---|
| `build_static_system` | Its output is cached. |
| `build_dynamic_context` | Its output is fenced and is built anew per request. |

## Four modules that deal with tools and payloads

| Module | Contents |
|---|---|
| `tools/registry.py` | It holds the tool contracts, kept in a fixed order. |
| `tools/presentation.py` | It holds payload schemas for the built-in presentation tools. |
| `serialization.py` | It holds the payloads returned by read tools. |
| `enrichment.py` | It joins the built-in components to session records and handles partial payloads while streaming. |

The word "payload" appears in three of those four rows, so the kind of payload decides which file to open. A schema for a built-in presentation tool is in `tools/presentation.py`, the result that a read tool sends back is in `serialization.py`, and an incomplete payload during streaming is the concern of `enrichment.py`.